**Is the API reference file in the Zoom plugin's team-chat skill the full spec for Zoom's chat endpoints?**

No, it is intentionally lightweight. The Zoom plugin is a partner-built Claude plugin in Anthropic's knowledge-work-plugins GitHub repository, made for planning, building, and debugging Zoom integrations. Its team-chat skill includes a file at `partner-built/zoom-plugin/skills/team-chat/references/api-reference.md`, headed "API Reference Pointers". The file says of itself: "This doc is intentionally lightweight; prefer the official REST reference for the authoritative schema."

It gives the send-message endpoints for the Team Chat API and the Chatbot API, a short list of typical needs, and a few checks for token errors. For the authoritative schema, use Zoom's official REST reference.